**The compaction summary: a section for learned facts**

The compaction summary is what remains of a conversation after `compaction_control` fires on `client.beta.messages.tool_runner` in the Anthropic Python SDK (0.74.1 or later). In the Claude Cookbook tutorial of November 24, 2025, it had a dedicated section, "Key Knowledge Base Info Learned", for reusable facts from knowledge base searches. Entries included password reset links expiring in 1 hour and refunds taking 5-7 business days. These stayed available for later support tickets although the full search results had been discarded. This was SDK-based compaction; Opus 4.6 users are advised to use server-side compaction.